An engineering manager wants a bot that collects daily updates in her team's Zoom chat and knows who belongs to each channel. Her developer asks which Rivet clients to use and how each one signs in.

The rivet-sdk skill of the partner-built Zoom plugin for Claude, in anthropics/knowledge-work-plugins, covers this as the Team Chat standup bot with channel intelligence. It pairs two Rivet modules: `ChatbotClient` and `TeamChatClient`. Authentication is split between them. The chatbot authenticates with Client Credentials, while the Team Chat APIs use either User OAuth or S2S (server-to-server) authentication.

Two modules appear because the bot does two jobs in this scenario: it receives slash commands at the chatbot webhook, and it looks up channel and member lists through Team Chat endpoints. The developer therefore plans for two kinds of authentication rather than one.